A developer behind a language-tutoring site hosts the lesson generator on App Engine. He wants the generator to call the Claude API using the identity it already has on Google Cloud, and his manager has asked for a list of the work involved.

Workload Identity Federation (WIF) is the Claude Platform feature that fits, and the Google Cloud setup has three parts. First, he registers the Google issuer, `https://accounts.google.com`, with Anthropic. Second, he binds the generator's Google service account to an Anthropic service account through a federation rule, which matches claims in the token and names the target account. Third, the workload fetches its Google identity token and exchanges it at `POST /v1/oauth/token` for a short-lived Claude API access token.

The Claude Console has a wizard for the Anthropic side. On the Workload identity page, he clicks **Connect workload** and selects the **Google Cloud** tile.